**Q: My understanding was that the Google-managed Claude offering only supports in-thread system messages on Opus. Has that been my mistake?**

Yes, the support is much broader than Opus. Claude Models on Google Cloud (Google managed) accepts mid-conversation system messages through the Messages API on thirteen models from five families:

| Family | Versions |
| --- | --- |
| Claude Fable | 5.2, 5.1, 5 |
| Claude Mythos | 5.2, 5.1, 5 |
| Claude Opus | 5.6, 5.5, 5, 4.8 |
| Claude Sonnet | 5.6, 5.5 |
| Claude Haiku | 5.5 |

With any of them, you append a `{"role": "system"}` message to `messages` at the point where the new instruction becomes relevant. The cached prefix before it stays intact, which editing the top-level `system` field would not allow.